Lukas writes a news-briefing app. His citation code handled uploaded PDFs, but it now breaks on answers drawn from searches, where he wants a clickable link under each claim and finds no page numbers.

A `text` block in a Claude Messages API response can carry two search-related citation types besides the document ones. A `web_search_result_location` citation has `cited_text`, `encrypted_index`, `url` and a `title` that may be null and is at most 512 characters. A `search_result_location` citation has `cited_text`, `search_result_index`, `source`, a nullable `title`, `start_block_index` and `end_block_index`.

The link lives in `url` for the first type, while the second type has `source` instead. In Python, for a parsed text block:

```python
for c in block["citations"] or []:
    if c["type"] == "web_search_result_location":
        print(c["title"] or c["url"], c["url"])
    elif c["type"] == "search_result_location":
        print(c["title"], c["source"])
```